**My plan: begin a Managed Agents session on one model for exploration, then move that same session to a different model for the final write-up. Doable?**

Not within one session. Claude Managed Agents fixes the agent's model configuration for the session's lifetime, which covers both the model and its `inference_geo` pin. Among agent-configuration fields, `sessions.update()` reaches only `tools` and `mcp_servers`.

The model has to be chosen when a session is created, so the write-up step needs its own session. Create that one with `agent_with_overrides` and a `model` value. A `model` override replaces the agent's `model` object in full. The agent's `effort` isn't carried over, and leaving out `inference_geo` clears the agent's pin, so the session follows the workspace's default inference geo.